**`predefined_agents` lists (Claude Managed Agents)**

`subagents.predefined_agents` and `workflows.predefined_agents` are two independent lists of saved agents in a `multiagent_20261001` configuration, set through the Claude Managed Agents Create Agent request (`POST /v1/agents`, beta, header value `managed-agents-2026-04-01`). Each can hold at most 20 agents. Putting an agent in one list does not add it to the other. Both default to null, and null has the same meaning as an empty list: no predefined agents.

```json
{
  "multiagent": {
    "type": "multiagent_20261001",
    "subagents": {"type": "enabled", "predefined_agents": ["<agent-a-id>"]},
    "workflows": {"type": "enabled", "predefined_agents": ["<agent-b-id>"]}
  }
}
```